**Q: Two pypdf checks against the `pdf` skill in Anthropic's research-agent demo: title and author come off the reader's metadata, and `rotate(90)` turns a page clockwise. Do I have both right?**

Both are right. In the claude-agent-sdk-demos `pdf` skill, `reader.metadata` exposes the attributes `title`, `author`, `subject` and `creator`:

```python
reader = PdfReader("document.pdf")
meta = reader.metadata
print(f"Title: {meta.title}")
print(f"Author: {meta.author}")
print(f"Subject: {meta.subject}")
print(f"Creator: {meta.creator}")
```

For rotation, `page.rotate(90)` turns the page 90 degrees clockwise, and the skill calls it before adding the page to a `PdfWriter`:

```python
reader = PdfReader("input.pdf")
writer = PdfWriter()

page = reader.pages[0]
page.rotate(90)  # Rotate 90 degrees clockwise
writer.add_page(page)

with open("rotated.pdf", "wb") as output:
    writer.write(output)
```

This example rotates the first page and writes it to `rotated.pdf`. `PdfReader` and `PdfWriter` are imported from `pypdf`.